A file's name, a project's docs and the intent behind a configuration setting are all ruled out as grounds for saying that an attacker can reach a piece of code. What counts is a recorded trace of the real path, running from an entry point to the code in question. A claim that parsing happens before the enablement check likewise waits until the code itself confirms that order. These instructions to Claude come from Default Attack Surface Reduction, Stage 1 of the attack-surface-analysis skill in the Claude Security plugin for Claude Code.